When the model or platform behind a Claude API request cannot accept `role: "system"` entries in `messages[]`, an application may still need to pass a new operator instruction partway through a chat. It can write the instruction as text in a user turn, which gives the same caching profile as a mid-conversation system message. The developer should keep in mind that text in user or tool content can be forged, so this route is open to prompt injection. The fallback is known as a user-turn `<system-reminder>` block.